January 19, 2027 is the date on which Enterprise organizations get a new default: Claude's ability to look up sign-in codes in connected apps becomes on by default, where it's available and where no owner has chosen to keep it off. Until then, Enterprise plans have it off by default. Team plans already have it on by default. The setting in question is named **One-time sign-in codes**.